Forty minutes into a refactor, Yuki closes the browser tab holding the comparison page Claude Code made for her. The link has long since scrolled away, and she starts paging up through the terminal to find it.

There is a quicker route. The page is a Claude Code artifact, a live web page published from the session to claude.ai, and pressing `Ctrl+]` reopens the session's most recent one. Yuki can also check just below the prompt, where a `⧉` pill shows the artifact's name. When the session has produced several artifacts, the pill shows a count in place of a name. In fullscreen mode, clicking that pill opens the `/artifacts` list, which helps when the page she wants is not the latest one, because `Ctrl+]` targets the most recent artifact.